**Q: Since Claude runs web searches on its own, I figured the search terms are hidden from me. Is there really no way to see what it looked up?**

The query is visible. When Claude uses the Claude API's built-in web search tool (type `web_search_20250305`), the response includes a `ServerToolUseBlock`, a block that shows the exact search query Claude used. It might read, for example, "best exercises building leg muscle strength scientific research". The results appear separately, in a `WebSearchToolResultBlock`. Reading the two together tells you precisely what Claude searched for and which sources came back. Keep in mind that the Web Search tool only becomes usable after your organization enables it in the settings console at https://platform.claude.com/settings/capabilities.